**Turning Claude on in one Slack channel with Terraform**

To enable Claude in a single Slack channel and give it stored instructions, a Claude Enterprise organization supplies two things in Terraform. One identifies the channel by Slack's own IDs, `workspace_id` and `channel_id`, inside `slack`. The other holds `enabled` and `instructions` inside `settings`. Both go in the beta Claude Tag resource `anthropic_beta_claude_tag_slack_channel`, and `terraform apply` puts them into effect:

```hcl
resource "anthropic_beta_claude_tag_slack_channel" "incidents" {
  slack = {
    workspace_id = "T01ABCD2EFG"
    channel_id   = "C0123456789"
  }

  settings = {
    enabled      = true
    instructions = "Lead with what's broken and who's affected, then the next step."
  }
}
```